A Pro, Max, or Ultra subscriber can reach their spend limit in Claude Code while usage credits, the credits for working beyond the plan's usage limit, remain in the balance. At that point the limit can be raised or removed altogether from the terminal. To make either change, run `/rate-limit-options`.